A help desk technician, Sofia, gets a ticket from a new hire: his Claude Code sessions never seem to go through the company gateway, although everyone else's do. She is about to reinstall everything.

A quicker step is `/status` in Claude Code. Claude Code in the terminal doesn't use the connection set in the Enterprise Admin Console when it can't use the gateway or base URL, and `/status` names the setting responsible. Two example causes are worth checking:

- The **Helper script** from the **Connection** page is missing from the computer.
- The sign-in flow of the gateway or Amazon Bedrock proxy is `broker`, and the administrator hasn't allowed browser sign-in.

These are examples, and other causes are possible. Until the cause is fixed, the session uses the provider and credentials set on the computer, or doesn't start if nothing sets a provider.